**Q: Tool withdrawn via `tool_removal`. Can its beta header go now?**

No. With the Claude API beta `inline-tools-2026-09-15`, a `tool_removal` block in an appended `role: "system"` message withdraws a tool by reference, but it does not erase the earlier message that defined the tool. That definition remains in the history you send on each turn. If the definition uses a dated tool `type` that requires its own beta header, that header belongs on every later request of the conversation.

The same holds when a newer `tool_addition` replaced the tool instead of removing it. Deleting the old definition message is no way around this, because removing a message already sent counts as an edit and can invalidate preserved thinking, the earlier `thinking` blocks that are checked against the history before them.